**Scheduled task runs in Claude start fresh**

Claude scheduled tasks, a feature of the paid plans (Pro, Max, Ultra, Team, and Enterprise), let you describe work once and have Claude repeat it on a cadence such as daily or weekly. Every run starts fresh. For that reason the task's instructions should hold everything the work requires: which channels or folders to read, what period to cover, and what form the result should take. You can open the task from the **Scheduled** page and edit its instructions if something is missing.